Kenji handles recruiting operations at a healthcare staffing firm. A new client has signed, and an applicant's past employer and nursing school are missing from the firm's Manatal records. He wants to know whether Claude can create entries other than people and vacancies.

The Manatal plugin for Claude goes beyond candidates and jobs. Among the tools on its Claude marketplace listing, meaning the named operations it provides, are four that create other kinds of record: `create_employer`, `create_organization`, `create_position` and `create_school`. The list also includes `list_industries`, a tool for listing industries. For Kenji, the names that fit his gaps are `create_organization`, `create_employer` and `create_school`. These sit alongside `create_candidate` and `create_job` in the same plugin, which he adds from the listing with "Add to Claude".